**`claude --continue` after a memory warning**

`claude --continue` resumes a Claude Code conversation in a fresh process. It is the second half of the fix for the critical memory usage warning, which appears when a session's heap memory passes 2.5GB: restart Claude Code to free the memory, then resume.

```bash
claude --continue
```

Running `/compact` also frees memory, provided the session is outside fullscreen rendering.